Sign-in setup is an administrator's task that the console on a self-hosted Claude Managed Agents server depends on. When it hasn't been done, the console can say that logging in isn't set up on this server. An administrator then needs to complete it by configuring single sign-on with the terminal login, serving the console over HTTPS, and adding the console's address to the identity provider application.